Two different faults leave an empty column under a variant in the claude-api skill's lightweight eval report. One is a run in which all repetitions came back with a non-ok `status`. The other is a `grade` emitted in some shape other than the `{metric_id: number}` dict. Looking for such blanks, together with reading the variant and case counts in the header, makes up the verification for output from `build-report-lite.mjs`.